A game studio sends all of its Claude traffic through the Default Workspace. It wants extra safeguards on its internal code-review tool but not on its dialogue-drafting tool, and a developer proposes a per-request switch in their own proxy.

Enterprise Frontier Safeguards (EFS), a beta offering on Claude Platform, is scoped by workspace. Once it is on for a workspace, it applies to every request in that workspace, whichever model the request goes to. Covering only part of the traffic therefore takes separate workspaces. The studio should give the code-review tool its own workspace, turn EFS on there in the Claude Console, and keep dialogue drafting in a workspace without it. The code-review traffic has to move in any case, since the Default Workspace can't use EFS.